The `InstructionsLoaded` hook in Claude Code exists for observability. It fires when a `CLAUDE.md` or `.claude/rules/*.md` file is loaded into context, and it runs asynchronously. Blocking and decision control aren't supported for this event, so a handler can record that an instruction file loaded but has no means of stopping or changing the load.